A failed PDF or image conversion of a pitch deck has a fallback sequence. It starts by confirming that LibreOffice is present with `which soffice`, moves on to running `libreoffice --headless --convert-to pdf presentation.pptx`, and ends, if neither step resolves the problem, with opening the presentation by hand in PowerPoint or LibreOffice and exporting it. This troubleshooting order is part of the error handling in the pitch-deck skill, which belongs to the Pitch Agent plugin of Anthropic's financial-services repository.